**Left bars, ASCII frames, arrows, and dashes around a mod's box**

For a lone bar (`▎`) down the left side of a terminal box, with the remaining three sides blank, a Claude Code mod sets `borderStyle` on its `Box` element to `'quote'`. (A mod is a plugin that draws through a `ui.render` hook.) An ASCII frame made of `+`, `-`, and `|`, such as `+--+`, is named `'classic'`. Arrows pointing inward come from `'arrow'`, and dashed lines whose corners stay blank come from `'dashed'`.

```js
borderStyle: 'quote'
```